**A handover note for the next shift**

A night-shift developer at a parcel-locker operator wants to leave a short note on the state of the company's prompt-checking server. The Inference hooks settings page in Claude Enterprise, where an AI security server gives allow or deny verdicts, has an endpoint health area with five items to copy:

* **Endpoint status:** Healthy, Tripped, Not enforcing, or Not configured when no endpoint has been saved.
* **Failures per minute:** averaged across the last 2 minutes.
* **Block rate:** the share of verdicts that were denials, visible while rollout is under 100 percent.
* **Circuit breaker tripped:** the last time the breaker, which stops enforcement, tripped.
* **Recent errors:** the latest failures.

The note shouldn't say "healthy" on these readings alone. The panel is best-effort: when Anthropic can't read the counters, it displays zero failures and no errors.